While logging request settings for a wine cellar inventory app, a Ruby developer prints the service tier constant and sees a bare word instead of the enum object that Sorbet experience led them to expect. They wonder whether the gem is misconfigured.

Nothing is wrong. The Anthropic Ruby SDK does not depend on `sorbet-runtime`, so it cannot provide `T::Enum` instances. It offers "tagged symbols" instead. At runtime these are always primitives, while Sorbet sees a more specific type.

```ruby
# :auto
puts(Anthropic::MessageCreateParams::ServiceTier::AUTO)

# Revealed type: `T.all(Anthropic::MessageCreateParams::ServiceTier, Symbol)`
T.reveal_type(Anthropic::MessageCreateParams::ServiceTier::AUTO)
```

The constant `Anthropic::MessageCreateParams::ServiceTier::AUTO` is simply the symbol `:auto` when the program runs. Its revealed type combines the `ServiceTier` tag with `Symbol`, so the logging code should treat the value as a symbol and not as a `T::Enum` object.